**Claude Console: where's the workspace switcher?**

It's in the sidebar of pages that belong to a workspace. Open such a page in the Claude Console, for example Files at `platform.claude.com/files`, and use the workspace picker in the sidebar to move from one workspace to another.

Switching is separate from administration. Creating and managing workspaces happens on the Workspaces page (`platform.claude.com/settings/workspaces`), and adding or removing members happens on the Members page (`platform.claude.com/settings/members`). If you hold the organization user or developer role and need to work in a particular workspace, an admin has to add you to it first.